**Q: Judging by the header name `agent-memory-2026-07-22`, I assume agent memory first reached the Ruby SDK on July 22, 2026. Correct?**

No, the date in the header's name is misleading on that point. Memory for Claude Managed Agents reached the Anthropic Ruby SDK as a public beta in version 1.36.0, released on 2026-04-23.

The `agent-memory-2026-07-22` beta header was a later addition. It arrived in version 1.55.0 on 2026-07-02, twenty days before the date written in its name. The release actually dated 2026-07-22 was version 1.57.0, which covered other Managed Agents features such as model effort. For the Memory public beta the first version was 1.36.0, and for this header it was 1.55.0.